**How Jamf chose an enterprise AI platform**

Jamf, a software company that manages and secures Apple devices, started its AI program from a problem of time. According to Anthropic's case study, skilled employees were spending significant hours on documentation, communications drafting, information synthesis and policy navigation. Leadership did not want AI adoption to happen organically and inconsistently across departments, so it looked for a deliberate, governed program from day one. Melissa Dunham, Jamf's Senior Director of Information Technology, said the program was built around one question: "What would our employees work on if the routine took care of itself?"

The company compared several enterprise AI platforms on five criteria: model quality, data privacy, administrative controls, cost and ease of adoption. Building on an API would have consumed engineering resources and produced a tool accessible mainly to technical users. Claude Enterprise offered a secure, immediately deployable interface that any employee could use on the first day, and its enterprise-grade controls met Jamf's SOC 2 and ISO-27001 compliance posture.

In that evaluation, Claude stood out for the quality and nuance of its responses on the tasks Jamf cared about most: complex analytical work, long-form drafting and situations that required careful reasoning. The context window also proved significant for use cases involving large documents and technical content.

For purchasing, Jamf went through AWS Marketplace. Its reasons were accelerated procurement cycles and consolidated billing, which let teams reach Claude Enterprise capabilities sooner.